Summarizing customer interactions, evaluating agent performance and comparing channels can all be done from inside Claude, as can analyzing trends, identifying operational risks, uncovering top issues, finding supporting examples and getting relevant how-to guidance. That set of tasks is what the Claude marketplace listing claims for InfiniteWatch MCP, a connector for data from voice calls, text conversations and web sessions.